**Running totals in streamed usage data**

Token counts that the Claude Messages API reports in a `message_delta` stream event are running totals rather than increments, so adding the values of several such events together would overcount. This holds for `output_tokens` and for the three input counts, `input_tokens`, `cache_read_input_tokens` and `cache_creation_input_tokens`, any of which three may be null. A nullable output breakdown (`output_tokens_details`) and nullable server tool request counts (`server_tool_use`) travel with them. The object holding all six fields is the event's `usage`, of type `MessageDeltaUsage`.